**Language package registries in the default allowlist for Claude Code cloud environments**

The default allowed domains, which Claude Code cloud sessions reach under **Limited** access with **Allow package managers** checked, include these registry hosts:

* JavaScript: registry.npmjs.org, registry.yarnpkg.com, jsr.io
* Python: pypi.org, files.pythonhosted.org
* Ruby: rubygems.org
* Rust: crates.io, rustup.rs
* Go: proxy.golang.org, sum.golang.org
* JVM: repo1.maven.org, maven.google.com, services.gradle.org, plugins.gradle.org

Allowed Go hosts don't guarantee a download: `go get` can still fail for a module. Organizations with the unified HIPAA configuration applied should consult its network access rules.